**Q: How is a deprecated item supposed to look in the MCP schema under SEP-2577? Is there a standard comment format?**

There is a recommended one. SEP-2577, the Model Context Protocol (MCP) proposal created on 2026-04-14 that deprecates Roots, Sampling and Logging, says each deprecated item SHOULD receive a JSDoc `@deprecated` tag with a brief explanation. JSDoc is the comment style placed above a declaration in the TypeScript schema. This is the example for the `roots` client capability:

```typescript
/**
 * Present if the client supports listing roots.
 *
 * @deprecated Deprecated as of this specification version. Will be included
 * in all versions released within one year, then may be removed.
 */
roots?: {
  listChanged?: boolean;
};
```

The `roots` field itself remains defined, because the proposal removes no types, interfaces or union members. The requirement level for the tag is SHOULD rather than MUST.